Kofi makes custom keyboards and has collected dozens of AI tips in a notes file. The tips don't connect to one another, and he wants a small set of skills that he can apply to any piece of work with an AI assistant.

The 4D Framework in Claude Academy's "AI Fluency for builders" course gives him that structure. It consists of four interconnected competencies: Delegation, Description, Discernment and Diligence. The framework anchors every lesson of the course, which is written for product people, designers and makers, and it shapes every AI collaboration that the course includes. The 4-minute video in the first lesson previews the four Ds, and the next lesson introduces the framework itself. Kofi can start with the first lesson, "Welcome to AI Fluency for builders", and then go on to that next lesson.